Before writing any automation, a newly hired administrator at a Claude Enterprise organization wants a quick terminal check that her key can read which connectors coworkers have asked for in claude.ai.

A single curl call to List Connector Requests, part of the beta Connectors API, does it:

```bash
curl https://api.anthropic.com/v1/organizations/connector_requests \
    -H 'anthropic-version: 2026-10-21' \
    -H 'anthropic-beta: ce-connectors-2026-09-16' \
    -H "Authorization: Bearer $ANTHROPIC_API_KEY"
```

The call sends the API version, the beta header, and the key as a bearer token. Leaving out the beta header returns `404`. The key in `$ANTHROPIC_API_KEY` must be an Admin API key with the `read:connectors` or `read:org_audit` scope, or a Compliance Access Key with `read:compliance_org_data` while the Compliance API is enabled. A successful response holds a `data` array of Connector Requests, the most recently requested first, and `next_page`. Claude Platform (Claude Console) organizations and organizations with HIPAA readiness enabled cannot use this API.